**Sharing knowledge across a team in Claude Code**

Teams hoping for an advanced shared-memory feature in Claude Code won't find one yet; such features are still being explored. To get consistent configuration throughout an organization today, IT can place the same standardized file in each machine's `.claude` directory. That file is Claude.md, which for now is the main way Claude Code users share memory and knowledge with their team.